Marcus, a systems administrator at a university library, has been asked by a developer to send over "the values from the app" for a Zoom chat project. He has the app's config open and is unsure which items to copy.

The Zoom plugin's Team Chat get-started guide, in Anthropic's knowledge-work-plugins repository, lists four credentials that a Zoom Team Chat integration gathers from its app config:

- `ZOOM_CLIENT_ID`
- `ZOOM_CLIENT_SECRET`
- `ZOOM_BOT_JID` (bot type)
- `ZOOM_ACCOUNT_ID` (bot type use cases)

Which ones Marcus needs depends on the integration type. The user type (Team Chat API) posts messages as a user, and the bot type (Chatbot API) posts them as a bot. The first two credentials carry no type condition in the list, while the last two are marked for the bot type. If the library's project is a bot, Marcus collects all four.